**We're picking a model for an agent that must reflect after each tool result. Which Claude families and versions qualify?**

You're after interleaved thinking, where Claude can reason between tool calls. These models support it:

- **Fable:** Claude Fable 5, 5.1 and 5.2
- **Mythos:** Claude Mythos 5, 5.1, 5.2 and Claude Mythos Preview
- **Opus:** Claude Opus 4.6, 4.7, 4.8, 5, 5.5 and 5.6
- **Sonnet:** Claude Sonnet 4.6, 5, 5.5 and 5.6
- **Haiku:** Claude Haiku 5.5

Claude Opus 4.5 and Claude Haiku 4.5 are supported too, with a condition: they interleave only through the deprecated extended thinking together with the `interleaved-thinking-2025-05-14` beta. Under adaptive thinking, Claude determines which results need more thought, so reflection after every single result isn't guaranteed.